**Questions and answers on Managed Agents outcomes**

*What does an outcome add to a Claude Managed Agents session?*
It supplies a definition of done. The session learns what the end result should look like and how quality is measured, and the agent keeps revising until the outcome is met or its iterations run out. The feature is in beta.

*Who judges the work?*
A grader does. The harness provisions it when the outcome is defined, and it evaluates the artifact against your rubric, the markdown document of scoring criteria. Because it has a separate context window, the main agent's implementation choices do not influence it.

*What does the grader send back?*
It returns an explanation, either a summary of passed and failed criteria or a confirmation that the rubric is satisfied. The agent is handed this for its next pass.

*Can the session and the outcome be created together?*
Yes. Include a single `user.define_outcome` event in the create request's `initial_events`, spelled `initialEvents` in Java and PHP and `InitialEvents` in C# and Go. One call then creates the session and starts the work. The event looks like this when the rubric is a file uploaded through the Files API:

```json
{
  "type": "user.define_outcome",
  "description": "Build a DCF model for Costco in .xlsx",
  "rubric": { "type": "file", "file_id": "file_01..." },
  "max_iterations": 5
}
```

*Is it eligible for Zero Data Retention?*
No, unless you run self-hosted Managed Agents under Legacy ZDR. Sessions hold state, and transcripts persist until you delete them.